No analytics events are sent, and skill invocations, MCP tool calls and user identity go untracked: this is how the TRES Finance plugin for Claude Code describes itself in its README, which says it collects no usage telemetry. The statement leaves room for change. A future release may bring usage analytics back as an explicit opt-in, and the README promises that such a change would be disclosed both there and in the plugin description ahead of shipping.